A customer's monthly spending limit may need adjusting while your redirect URI edit is still waiting for Anthropic's approval. On a live Linked billing app (Claude Platform OAuth, beta), an adjustment in that window is handled under the rules used before launch, where anyone linking to an app that isn't live chooses a cap no higher than $50 USD per month. Those rules are called Caps while testing, and they govern cap changes until the approval arrives.